The SEP guidelines describe the full process for Specification Enhancement Proposals (SEPs) in the Model Context Protocol (MCP). They are the first thing to read for anyone who plans to propose a SEP or comment on one. After reading them, a contributor can open a new SEP or weigh in on an existing proposal. For a new proposal, the MCP roadmap also advises identifying the priority area it belongs to and raising it with the relevant Working Group, since SEPs with a group's support and a clear line to the roadmap move fastest.